Code that keeps a copy of a Claude Tag Slack channel's settings needs a cue for when to read the channel again. The beta Claude Tag API supplies one in the channel object's `updated_at` date-time, with two limits. A newer timestamp can result from a change to data that never appears in a response, so the settings may turn out to be identical. Bundles being attached or detached also go unreflected on their own. Any real change to a setting does advance `updated_at`.